Starting a brand-new pair-programming app, a solo founder wants each partner to see the other's editor. She has found two ways to display someone else's screen and would like to pick the preferred one.

For the Zoom Video SDK for Web, the partner-built Zoom plugin in Anthropic's knowledge-work-plugins repository recommends the VideoPlayer-based method, available in SDK 2.2.10 and later. The alternative, canvas-based `startShareView`, is marked legacy. With the recommended method, `stream.attachShareView(userId)` returns a VideoPlayer element, and the app appends that element to a container of its own. The call belongs in the handler for `active-share-change`, the event that reports sharing starting or stopping, when `state` is `'Active'`.

```javascript
client.on('active-share-change', async (payload) => {
  const { state, userId } = payload;
  if (state === 'Active') {
    const element = await stream.attachShareView(userId);
    document.getElementById('share-container').appendChild(element);
  }
});
```

She should confirm that her SDK version is at least 2.2.10.